While debugging an agent for a travel booking startup, Mei wants to see the activity of just one strand of a conversation instead of the whole thing. She also hopes to post a message straight into that strand.

The Anthropic TypeScript SDK covers the reading half through beta Managed Agents thread events, the events that belong to a single thread of a session. Both methods take `threadID` first:

```ts
client.beta.sessions.threads.events.list(threadID, { ...params });
// GET /v1/sessions/{session_id}/threads/{thread_id}/events
// -> BetaManagedAgentsSessionEventsPageCursor

client.beta.sessions.threads.events.stream(threadID, { ...params });
// -> BetaManagedAgentsStreamSessionThreadEvents
```

`list` returns the same page type as listing a session's events, while `stream` has a thread-specific return type. The posting half has no counterpart here: thread events have no `send` method. Sending exists only for session events, as `client.beta.sessions.events.send(sessionID, { ...params })`.